**`service_accounts.archive()`**

`client.beta.organization.service_accounts.archive(service_account.id)` archives a service account, the non-human member type that Claude Console organizations use for CI jobs and backend services. The Python SDK offers it from `anthropic` 1.1.0 as part of the Admin API wrapper. It shares the credential rule of all service account endpoints: only the `org:admin` OAuth token is accepted, and an Admin API key is rejected.

```python
client.beta.organization.service_accounts.archive(service_account.id)
print(f"archived service account {service_account.name}")
```